# Reference: Team vs. Enterprise Behavior in Claude Cowork Settings

Several Cowork admin settings behave differently by plan. The table applies to organizations whose members see **Chat** and **Cowork** as separate options.

| Setting | Location | Team plan | Enterprise plan |
|---|---|---|---|
| **Enable for your organization** (turns Cowork on or off) | Organization settings > Cowork, under **Cowork** | Applies to the whole organization | Applies to the whole organization; groups and custom roles can enable Cowork for specific teams |
| **Cowork in the cloud** (sessions that run remotely) | Organization settings > Cowork | On by default; an owner can turn it off at any time | Off by default |
| Built-in browser (the desktop app's own browser) | Organization settings > Capabilities | On by default | On by default unless you've turned it off |
| **Start new tasks in "Automatically approve" mode** | Organization settings > Capabilities | On unless turned off | On unless turned off, but new tasks outside the Cowork side panel in Chrome still start in **Manually approve** |

## Notes on the rows

To change **Enable for your organization**, sign in as an Owner or Primary Owner.

**Automatically approve** is the mode where Claude works without stopping to ask about each step. The "Start new tasks" setting controls whether new chats and tasks can begin that way. On both plans it depends on a second setting, **Allow "Automatically approve" mode**: when that one is off, "Start new tasks" is off as well.

For organizations that have enabled HIPAA, two rows can't be read from the table alone. Whether Cowork in the cloud and the built-in browser are available is set out in *Unified Claude Coverage for HIPAA customers*.